**Q: I set `CLAUDE_CODE_PLUGIN_CACHE_DIR` to move Claude Code's plugin files, yet `~/.claude/plugins` still has folders in it. Did the setting only half work?**

It's working as designed. Claude Code keeps plugin files and state records under a plugins root, which is `~/.claude/plugins` unless you set `CLAUDE_CODE_PLUGIN_CACHE_DIR`. Paths such as `cache/`, `marketplaces/`, and `installed_plugins.json` are relative to that root.

Two folders stay under `~/.claude/plugins` whatever the variable says:

- `synced/` holds the plugins that Claude Code synced from your claude.ai account.
- `.trash/` holds plugins that the claude.ai sync removed, such as after you turn one off on claude.ai or stop syncing.